**Before and after: rewriting task instructions for an end-to-end check**

A developer wants an agent in Claude Managed Agents (beta) to click through the checkout of a Node.js ticketing app. The agent works in a cloud sandbox, the Anthropic-hosted container of a `cloud` environment.

*First draft:*

> Install the latest Playwright. The app needs Node.js 24. Connect to the local Redis and PostgreSQL, then test checkout in Chromium, Firefox and WebKit.

*Revised:*

> Run `source use-node-24` in the shell that launches the app. Start the PostgreSQL and Redis servers before connecting. Use the Playwright package that is already installed, and test checkout in Chromium.

*Why each line changed:*

- **Playwright.** This browser automation library is pre-installed for Node.js and for Python's `python3` interpreter. The sandbox presets `PLAYWRIGHT_BROWSERS_PATH` to `/opt/pw-browsers`, so those packages locate their browser with no configuration. A different Playwright version would search for a browser build that the sandbox does not have.
- **Browsers.** Playwright drives the Chromium at `/opt/pw-browsers/chromium`, a location that is not on `PATH`. Firefox and WebKit are not installed, so they were dropped from the task.
- **Node.js.** A bare `node` gives version 22. Version 24 is installed too, and the `source` line applies it to the current shell, which is why the revision names the shell. The app's lockfile can belong to npm, Yarn, pnpm or Bun, as all four are present.
- **Databases.** PostgreSQL 16 and Redis 7 include both server and client (`psql`, `redis-cli`), but the servers are not running by default. A test fixture that uses SQLite would go through a language binding, such as Python's `sqlite3` module.